**Is it fine to build one params slice at startup and reuse it across all my users' message threads in Go? I figured the SDK copies whatever I pass in.**

It doesn't copy them. Message threads (beta) in the Anthropic Go SDK hold on to the slices, maps and pointers you pass, and edits to those values can reach later requests, including automatic resumes of turns that stopped early. If one user's handler modifies a shared slice, another user's next request may carry the change. Give each user their own thread and their own values.

The same sharing applies inside a single thread: both `Fork` and `NewToolRunner` share the thread's `MCPServers` slice, so a forked thread or a tool runner uses the same slice as the original.